Searching, reading and extracting make up most of the research that a coordinator delegates in Claude Managed Agents (beta). These activities consume a large number of input tokens while involving little hard reasoning. That combination is the reason to run them on a cheaper model than the coordinator's, for example a worker agent on Claude Haiku 5.5 serving a coordinator on Claude Opus 5.6. The worker's tokens are billed at its own model's rates.